Code that assembles its own HTTP calls to Claude on Google's Agent Platform has to settle one question before it finishes the endpoint URL: does this request stream? On Claude Models on Google Cloud (Google managed), the answer decides the final part of the address. A streaming call targets an Agent Platform endpoint URL that closes with `:streamRawPredict`, while an ordinary call that doesn't stream closes with `:rawPredict`. A helper function that supports both modes needs both endings available.